Claude Opus 4.5's 200k context window proved essential for Mintlify, according to Anthropic's case study on the developer documentation platform. Documentation sites often span hundreds of pages covering APIs, SDKs, tutorials and reference materials. With that window, Mintlify could process an entire documentation codebase in a single request instead of chunking the content and losing context, so its AI assistant could give more accurate, contextually relevant answers.